"Last check didn't finish" has the same first remedy as "Failed" on the risk detection page of a self-hosted Claude Managed Agents server: click **Run check**, or wait for the next check. One cause of failure is the server shutting down while the check runs. If the retry fails too, move on to the server log and search for `call failed`.